An organization that wants to stay on zero data retention, yet meets the Claude API error saying data retention must be enabled, has choices other than enabling 30-day retention. Switching to Claude Opus 5.5, or to another model that does not require retention, avoids the requirement. If the model in question is Claude Opus 5.6, the organization can find out whether eligibility under legacy zero data retention (Legacy ZDR) is possible for it. Organizations that qualify can also use Enterprise Frontier Safeguards.